**Q: What's the RainFocus connector for Claude, in a nutshell?**

It is a connector listed in the Claude marketplace on claude.com, made for people who run events on RainFocus. Once it is added, you can manage four kinds of event records from within Claude: attendees, sessions, exhibitors, and meetings. The listing sums this up as "Manage attendees, sessions, exhibitors, and meetings for your RainFocus-powered events — all from Claude." The words "RainFocus-powered" set the scope: the connector works with the data of events held on the RainFocus platform, and it requires a RainFocus account with Integration Suite access and a configured MCP Profile.